**Q: Markifact's TikTok plugin in Claude does GMV Max reporting too, correct?**

Correct, going by Markifact's own listing. TikTok Ads by Markifact, the plugin in the Claude marketplace for creating, managing and reporting on TikTok Ads, includes Markifact's TikTok Ads MCP, and Markifact says that this MCP "pulls reports including GMV Max." GMV Max is the one report type the listing names, and the word "including" presents it as part of a wider set of TikTok Ads reports. Reporting sits alongside the MCP's other jobs in the listing: building campaigns, ad groups and video and image ads, and managing budgets, statuses and targeting.